Consider a support product that hands each incoming ticket to a Claude agent. For every ticket it must start a session, watch the event stream, answer tool calls and send events back. Because that loop runs per task and per turn, it goes in the product's own code rather than in a terminal or CI job. The tool for it is an Anthropic SDK, typically through `sessions.create()`, `events.stream()` and `events.send()`. On the Claude API, sessions and events of this kind are called the data plane.